# Import order and module identity under `httpx2.alias_httpx()`

Two ways exist to move Python code onto `httpx2`, the fork of `httpx` that `anthropic` Python SDK 1.x uses for HTTP. One edits the imports wherever an `httpx` object is handed to the SDK or received from it. The other is a single call, `httpx2.alias_httpx()`, that acts on the whole process: afterwards `import httpx` gives `httpx2` and `import httpcore` gives `httpcore2`, and no other code needs editing.

```python
# the very first lines of the application's entry point
import httpx2

httpx2.alias_httpx()

import httpx  # now the httpx2 module: httpx.Client is httpx2.Client
```

The last line does not load a wrapper. The name `httpx` is bound to the `httpx2` module, which is why the identity test `httpx.Client is httpx2.Client` holds. The application's own `httpx` code and the SDK therefore work with one set of classes.

That shared identity explains when the alias is the better route. An application that uses the same clients, transports or exception types for the SDK and for its other `httpx` code should reach for the alias in place of module-by-module edits.

Two hard rules apply. The first concerns timing: the call has to happen before anything imports `httpx` or `httpcore`, and it raises `RuntimeError` otherwise. Placing `import httpx2` and the call at the very top of the entry point satisfies the rule, and an accidental second call does nothing. The second concerns ownership: the alias is for applications only and never goes on a library's import path.